**Default timeouts for `command`, `http` and `mcp_tool` hooks in Claude Code**

Claude Code hooks of type `command`, `http` and `mcp_tool` have a default timeout of 10 minutes. Claude Code lowers that default to 30 seconds for hooks on `UserPromptSubmit`, `Interrupt`, `PreModelSwitch` and `PostModelSwitch`, and to 10 seconds for hooks on `MessageDisplay`. Each hook can override its default with the `timeout` field, which takes seconds, so `"timeout": 120` means two minutes. `SessionEnd` hooks follow a separate shared budget of 1.5 seconds by default.